A developer building a photo-captioning script with the Claude API needs the picture and the instruction to travel in the same user message. With the `@anthropic-ai/sdk` package for TypeScript, both go into an array assigned to that message's `content`. One entry has `type: "image"` and a `source` object, which may point at a URL or carry base64 data. The other entry has `type: "text"` and states what is being asked. The request is then sent with `client.messages.create`, and this use of images is called vision.

```typescript
content: [
  {
    type: "image",
    source: { type: "base64", media_type: "image/png", data: imageData },
  },
  { type: "text", text: "What's in this image?" },
],
```

Here `imageData` is the base64 string.